**Q: On our Team plan, Claude checks with me before every Teams message. Can I turn that off?**

Only in certain cases. On Team and Enterprise plans, in chat and Cowork, Claude's Microsoft 365 connector asks each time before sending a Teams chat message or posting or replying in a channel. There are two exceptions: your admin set that Teams tool to Always allow on or after November 9, 2026, or your organization first added the connector after November 9, 2026. Claude then asks by default, and you can choose Always allow if your admin allows it. An Always allow choice you made earlier can take effect right away, so Claude can stop asking. Neither exception applies in organizations that have enabled HIPAA.